**Q: Quickest way to flag one bad Claude reply?**

Press the thumbs down button. It lets Anthropic know that the particular response was unhelpful, so it suits cases where a single answer missed the mark. A typical case is a hallucination, the term for Claude occasionally producing incorrect or misleading information, such as a convincing quote with no basis in fact. If you have broader thoughts or suggestions to share in your own words, you can write to Anthropic at feedback@anthropic.com.